**Analytics before gateway sign-in in Claude Code 2.1.251**

Analytics in Claude Code changed their pre-sign-in behavior with version 2.1.251 on August 28, 2026. They no longer turned off before sign-in for the sole reason that managed settings force gateway login, or that managed settings cannot be read. Two routes still kept analytics off: being signed in to the gateway, and the `DISABLE_TELEMETRY` variable.